**I omitted `team` from my update, expecting it to disappear. Why is it still on the project?**

An update changes only the project tags it names, so leaving a tag key out preserves it. To remove a tag from a claude.ai project with the beta Admin API for Claude Enterprise, name the tag key and set it to `null`, which is `None` in the Python SDK:

```python
client = anthropic.Anthropic()

project_tags = client.beta.organization.apps.projects.tags.update(
    "claude_proj_01KGp4eZNug9ri4kE35RSppq",
    tags={"team": None},
)
```

The response lists the tags that remain. Removal has two consequences to check first. Usage that occurs while the project has no `team` value stays untagged in reports, even after you set the tag again. And if the tag key or the value is archived, you can't set that tag again.